Whether a Claude Desktop on 3P sign-in presents the device identity claim to Entra Conditional Access depends on the flow. With Microsoft Edge signed in to the work account on an Entra-joined Windows machine, or a macOS browser that has Microsoft's Enterprise SSO integration, browser sign-in includes it. A browser without device identity integration does not. The flow that omits the claim in every case is device-code sign-in.